Hana writes firmware on a Windows laptop but does her builds in a Linux environment on the same machine, and sometimes on a remote build server. Her administrator installed the proxy's client certificate on the laptop and asks whether anything else is needed for her coding work.

It is. With Claude Desktop on third-party (3P) and a gateway that requires mutual TLS (mTLS), Code sessions over SSH or in Windows Subsystem for Linux (WSL) need more than the device's own setup. Claude Code must also be given a certificate on the SSH host or in the WSL distribution.

If the administrator uses Claude Code managed settings for this, he should follow the procedure for adding a key to Claude Code managed settings. New managed settings can replace Claude Desktop's policy, including the sandbox.